Before pairing two Claude models in an architecture such as an advisor or an orchestrator, a developer needs a single-model baseline to judge the pairing against. A multimodel strategy has to beat the accuracy-versus-cost curve that one model already offers. That curve comes from trying two or three effort levels, meaning different amounts of thinking, tool calling, and self-verification, on a sample of real traffic from the workload. The procedure is called sweeping effort.